**What should I search for to find network calls in an Agent Skill?**

*I've done plenty of code audits. For Skills specifically, which strings should I grep, and only in the scripts?*

Search the instructions as well as the scripts, because either can contain network access. The patterns to look for are:

```
http
requests.get
urllib
curl
fetch
```

URLs, API endpoints and network calls in an Agent Skill are rated High concern in the enterprise risk assessment, since each is a potential route for exfiltrating data. Finding the calls is only part of the job. Whenever the Skill references an external URL, confirm the destination, including redirects, and verify that it points to a domain you expect.